An `invite_...` ID identifies one organization invite in the Claude Admin API, and it is the argument that `client.organization.invites.delete` takes in the Python SDK. Such IDs can be read from `client.organization.invites.list`, which reports each invite's `id`, `email` and `status`. That list holds pending, accepted and expired invites together.

```python
client = anthropic.Anthropic()

for invite in client.organization.invites.list(limit=10):
    print(f"{invite.id}: {invite.email} ({invite.status})")

deleted_invite = client.organization.invites.delete("invite_015gWxHNr6h6TdRPZTmuCGnn")
print(f"id: {deleted_invite.id}")
```